If `git worktree remove` refuses the worktree of a Claude Code background session that is still running, the cause is a lock. Claude Code locks the separate working directory it created for a backgrounded session until the session stops running, and its periodic sweep of old worktrees skips that directory in the meantime. Agents get matching protection: cleanup happening at the same moment can't delete an agent's worktree during its first run, the period before any resume. In both cases the mechanism is git's own `git worktree lock`, taken by Claude Code.